A startup's head of engineering remembers that a login redesign changed direction during a call some weeks ago, but not what was said or why she agreed to it. She wants the actual words, not just a calendar title.

In the Find Your Great connector on the Claude marketplace, that material falls under the Work Activity scope. Find Your Great builds a record of a person's work from Slack, GitHub, Linear and meetings, and a scope is a category of that record which the user can let Claude read. Work Activity covers activities, projects, decisions and meetings, and it includes message content and meeting transcripts. She grants it on the consent screen, where each user chooses which scopes to allow, and can then ask something like the listing's example: "What decisions did I make on the authentication project, and why?"